A concert finder wants a status line reading "Looking up: ..." while its assistant works. The first attempt read the opening event and found nothing. The second decoded each later event as JSON and crashed on fragments.

When Claude's web search tool is streamed through the Messages API, the call is a `server_tool_use` content block whose `content_block_start` event has `input` set to `{}`. The query follows in `input_json_delta` deltas, each with a `partial_json` string that may be empty or may end mid-word. These are the pieces from Anthropic's Claude Opus 5.6 example, joined in Python:

```python
import json

pieces = ["", "{\"query", "\":", " \"weather", " NY", "C to", "day\"}"]
print(json.loads("".join(pieces)))  # {'query': 'weather NYC today'}
```

No single piece is valid JSON. The concert finder should append every `partial_json` value for that block's `index` and parse the combined string once `content_block_stop` arrives.